**Q: What goes in the body when I deny an increase request? Is there a field for a reason?**

The deny endpoint of the Claude Enterprise Admin API (public beta, for Enterprise organizations with usage credits enabled) has a single request body field, and it isn't a reason. `suppress_notification` is an optional boolean that defaults to `false`. Set it to `true` and Anthropic doesn't email the member that their spend limit increase request was denied:

```json
{"suppress_notification": true}
```

Send that body to `POST /v1/organizations/spend_limit_increase_requests/{spend_limit_increase_request_id}/deny` with an Admin API key that has the `write:spend_limits` scope. Because the default is `false`, leaving the field out does not suppress the email.